Under the autonomous-pipeline reminder, a system reminder suggested for unattended Claude Fable 5 runs, a turn ends for one of two reasons: the task is complete, or the model is blocked on input that only the user can provide. Before finishing, the model is to inspect its last paragraph. A plan, an analysis, a question, a list of next steps or a promise about work not yet done signals that the work should be performed immediately with tool calls. Follow-up offers made once the task is finished remain acceptable.